At a ferry terminal, a talking kiosk built on the Claude API answers spoken questions about departures. For "When is the next boat to the island?" the first output is a call to the timetable tool, and the dashboard marks the turn as answered right then. Passengers, meanwhile, hear silence until the sentence about the 4:15 sailing begins.

The dashboard follows the general definition of time to first output, which ends at the first text or tool call. Voice is the exception. For a voice turn, the wait that usually matters is time to first visible output counted to the first text, because a tool call isn't speech.

The developer should keep the timer running through the timetable lookup and stop it when the first text arrives. `/claude-api latency-optimize` assumes this measure for a voice turn and states it as an assumption.